**claude.ai's role at the end of a Claude Tag audit**

claude.ai is the second-to-last stop in a full Claude Tag audit: check it for access and Slack channels that the lists of the Claude Tag API (beta, Claude Enterprise only) leave out. The last step is to flag settings and access that your policy forbids. Typical examples are an unapproved channel where Claude is turned on and a guest policy set to `allow`.